**Claude Science compared with a general AI assistant**

Anthropic distinguishes Claude Science, its public beta product for research, from general AI assistants. The difference does not come from a new model, since Claude Science runs on the Claude models that a user's plan already includes. It comes from added scientific skills and tools and from connections to databases and computing resources. In Anthropic's account, general assistants can discuss and write about scientific topics, but they typically cannot do the four things in the first column below.

| What general assistants typically can't do, according to Anthropic | What Claude Science does |
|---|---|
| Run a pipeline | It builds and manages the environments that each analysis needs and runs the analysis. |
| Navigate scientific databases | It reads literature and can query 60+ scientific databases. |
| Orchestrate cluster jobs | It writes batch scripts, then submits and manages jobs on the user's own machine or a remote compute cluster. |
| Keep track of what happened in a previous session | It saves provenance, the record of how a result was made, on every result. |

Within an analysis, variables, dataframes and loaded models stay in memory from start to finish, which keeps iteration fast. Claude Science also generates interactive artifacts, and it traces every step from data wrangling to publication.

Domain coverage comes from the life sciences plugin, which includes analysis skills and tools for genomics, single-cell, proteomics, structural biology, cheminformatics and more. Claude Science can connect to domain-specific open models as well.